`shared/replies.md` is a file in the Claude for Manufacturing plugin, found at `plugins/claude-for-manufacturing/shared/replies.md` in the GitHub repository anthropics/claude-plugins-official. Its title is "What a reply holds — documents, records, memory and names". The file is shared across every skill in the plugin and lays down four rules about what goes in front of the person and where things are kept.